Picking a supplier in Claude for Manufacturing leaves the ERP untouched and notifies nobody. No purchase order results, and suppliers hear nothing until the buyer sends a drafted award notice. Should a late or restated bid come in after the choice, the buyer is shown it, but only a new decision by the buyer alters what was recorded. The plugin's `approval-gates.md` file sets these three limits on the selection record kept by the `supplier-quote-request` skill.